**Comparing the `sub` claim with the session cookie's subject**

Two values can tell a Model Context Protocol (MCP) server whether the person in the browser is the one who used the MCP client: the `sub` claim, which is the authoritative subject from the MCP server's authorization server, and the subject in the browser's session cookie. With a valid cookie and matching subjects, the server can treat them as the same user. MCP 2026-07-28 suggests this comparison, non-normatively, for URL mode elicitation (directing users to an external link). It takes place on the server's own page that precedes third-party authorization, known as the connect URL.